Section F of the Service Specific Terms applies to a Claude Console Workspace when a zero data retention organization turns on 30-day data retention for it. The person making the change reviews terms in a confirmation dialog. Accepting them acknowledges that Section F applies to that Workspace and supplements the organization's agreement with Anthropic. Retention turns on only after acceptance.